**Moving to the bedrock-mantle endpoint: keep the same client class?**

*We call Claude on Amazon Bedrock from Python with `AnthropicBedrock`. If we switch to `bedrock-mantle`, I assume the class stays put since it's still Bedrock.*

The class changes. The Anthropic Python SDK ties each Bedrock client to an endpoint. `AnthropicBedrock` is for the `InvokeModel` API on the `bedrock-runtime` endpoint, and `AnthropicBedrockMantle` is for the `bedrock-mantle` endpoint. After the move, your import becomes:

```python
from anthropic import AnthropicBedrockMantle
```

Any code that stays on `bedrock-runtime` and `InvokeModel` should continue with:

```python
from anthropic import AnthropicBedrock
```

Your dependency list doesn't change, since `pip install "anthropic[bedrock]"` is the extra for both classes and both are imported from the base `anthropic` package.